# Briefing: OAuth app privilege tokens for raw capture in Zoom meetings

**Context.** Anthropic's knowledge-work-plugins GitHub repository holds a partner-built Zoom plugin, and one of its guides covers raw capture from meetings with the Windows Meeting SDK. Video arrives as YUV420 (I420) and audio as PCM. An app reaches this data by raw recording, under local recording permission, or by raw streaming, under live streaming permission.

**What the token does.** An OAuth app privilege token lets the app skip the "request permission from host" step. The guide labels this an advanced option, and it exists for both methods.

**Procedure.** The OAuth app requests a scope, calls a REST endpoint, and passes the resulting token to the SDK. The scope and endpoint depend on the method.

| | For recording | For streaming |
|---|---|---|
| Admin scope | `Meeting_token:read:admin:local_recording` | `Meeting_token:read:admin:live_streaming` |
| User scope | `Meeting_token:read:local_recording` | `Meeting_token:read:live_streaming` |
| REST call | `GET /meetings/{meetingId}/jointoken/local_recording` | `GET /meetings/{meetingId}/jointoken/live_streaming` |
| Join parameter | `app_privilege_token` | `app_privilege_token` |

The app requests either the admin scope or the user scope from the matching column. Recording names end in `local_recording` and streaming names end in `live_streaming`, while the join parameter is identical for both.

**Where it fits.** Three things must happen before any video is captured: the app initializes the SDK, authenticates with a JWT token, and joins the meeting successfully, reaching the status `MEETING_STATUS_INMEETING`. The JWT token belongs to the authentication step. The app privilege token is supplied as a parameter of the join step.